The `@zoom/rtms` SDK connects an app to Zoom Realtime Media Streams (RTMS) from a webhook callback. In the Zoom plugin for Claude's quickstart, `rtms.onWebhookEvent` receives each event, ignores everything except the three start events, creates a client and joins with the payload. The SDK accepts both `meeting_uuid` and `session_id` transparently.

```javascript
import rtms from "@zoom/rtms";

const RTMS_EVENTS = ["meeting.rtms_started", "webinar.rtms_started", "session.rtms_started"];

rtms.onWebhookEvent(({ event, payload }) => {
  if (!RTMS_EVENTS.includes(event)) return;
  const client = new rtms.Client();
  client.join(payload);
});
```